Bottom line is the first headed part of the drug competitive map written by the asset-comps skill in Anthropic's anthropics/life-sciences repository. It runs one or two short paragraphs, about 150 words in all. It covers where the subject asset (the drug being assessed) sits in the landscape, the two or three most direct threats and why, who reaches the market first and when, which patients remain open, and what would change the picture. Each statement rests on evidence given further down. It is a reading of the evidence, not a recommendation to invest, license or prescribe.